Compliance Access Keys, the Claude Enterprise credentials for the Compliance API, offer four scopes, and you select one or more when creating a key in claude.ai:

- `read:compliance_activities` reads the Activity Feed.
- `read:compliance_user_data` reads user content such as chats and files, along with organization users and group members.
- `delete:compliance_user_data` deletes user chats, files, projects, and code artifacts.
- `read:compliance_org_data` reads organization metadata, effective settings, and Security posture.